Every time a couple changes venues, a wedding-planning assistant rewrites its long standing prompt to add the new location, and the prompt caching it set up stops paying off. Prompt caching in the Claude API is a prefix match: a byte change anywhere in the prefix invalidates everything after it. Rewriting the top-level `system` parameter partway through a chat is therefore the wrong place for late-arriving operator instructions.

The better fit is a mid-conversation system message. The app leaves `system` untouched and appends a `{"role": "system", ...}` entry to `messages`, which preserves the cached prefix:

```python
messages = history + [
    {"role": "user", "content": user_message},
    {"role": "system", "content": "Venue changed: plan for the lakeside pavilion."},
]
```

The feature is model-gated, and unsupported models answer with a 400. The entry cannot be `messages[0]`; placing it last, directly after a user message, satisfies the placement rules.